**Compiler settings behind the MCP client's `build` folder**

Compiled code from the TypeScript Model Context Protocol (MCP) client tutorial lands in `./build`, because `"outDir"` points there while `"rootDir"` is `"./"`. The language level is `"target": "ES2022"`, and `"module"` and `"moduleResolution"` share the value `"Node16"`. Node type definitions come in through `"types": ["node"]`. Four switches are turned on: `strict`, `esModuleInterop`, `skipLibCheck` and `forceConsistentCasingInFileNames`. The top-level entries below select the files, and all of these settings live in the project's `tsconfig.json`.

```json
"include": ["index.ts"],
"exclude": ["node_modules"]
```